A data analyst, Ruth, wants to generate made-up inputs for her report-writing prompt from a notebook. She keeps her Anthropic API key in a `.env` file and doesn't want to paste it into a cell.

The Claude Cookbook notebook "Generate synthetic test data for your prompt template" (published August 16, 2024) has a Python setup that suits her. It installs three packages, loads the key and creates a Claude API client:

```python
%pip install -q anthropic IPython python-dotenv

import re
import anthropic
from dotenv import load_dotenv

load_dotenv()  # reads ANTHROPIC_API_KEY from .env if present
CLIENT = anthropic.Anthropic()
MODEL_NAME = "claude-sonnet-5-5"
```

The `load_dotenv()` call reads `ANTHROPIC_API_KEY` from a `.env` file if one is present. `CLIENT` is the `anthropic.Anthropic()` client, created with no arguments, and `MODEL_NAME` sets the model to `claude-sonnet-5-5`.